An estimator handed over a stack of documents at the start of setup and now wants to know what came of each one, in words he can follow without an IT background.

He will find it in the setup summary from the `onboarding` skill of the Claude for Manufacturing plugin. The summary says in plain language what is configured and what each live connector gives his plant specifically. It has one line for every file read in Step 2, the bulk document drop, saying what that file supplied. Commercial rates appear by state, who gave them and the date, and never by value.

One further line tells him where unfinished work will be kept: "Paused RFQs, supplier quotes and dashboard links will be kept on a private Open work page the first time you need one."